**Refreshing user context at runtime for Zoom Virtual Agent on the web**

Bringing user context up to date while a page is running takes three steps in the partner-built Zoom plugin's example from anthropics/knowledge-work-plugins. An async listener catches `zoomCampaignSdk:ready`, checks whether `waitForReady` is present and awaits it if so, and then performs the refresh.

```javascript
window.addEventListener('zoomCampaignSdk:ready', async () => {
  if (window.zoomCampaignSdk.waitForReady) {
    await window.zoomCampaignSdk.waitForReady();
  }
  window.zoomCampaignSdk.updateUserContext();
});
```

If `waitForReady` is missing, the wait is skipped. Either way, the refresh itself is done by `updateUserContext()`.